**Decision guide: compaction, context editing or message threads**

A developer building long conversations on the Claude API will meet three features with different controls and different things to verify before adoption.

| Feature | Control | Check first |
| --- | --- | --- |
| Compaction | A trigger config | Model support and beta headers |
| Context editing | Thresholds and a minimum-to-clear setting | Effect on the prompt cache |
| Message threads | The `thread` field | Thread lifetime and unsupported features |

**Considering compaction.** Start with eligibility. Compaction works only on supported models and it uses beta headers, so confirm the model and the headers before spending time on the trigger config.

**Considering context editing.** This is the feature to examine when the goal is to clear content out of the context. Thresholds govern the clearing, and a minimum-to-clear setting is part of the configuration. An application that relies on prompt caching should account for the interaction, because context editing affects the cache.

**Considering message threads.** Threads are used through the `thread` field, and SDK helpers exist for them. Two limits shape the decision. A thread lasts for a limited time, so a design cannot treat it as permanent. Some features are also unsupported with threads, so compare the features that the application already uses against that list.

When several candidates look plausible, test the hard constraints first: supported models for compaction, and unsupported features for threads. Either one can remove an option before any tuning begins.